Sofia is writing a Claude Code plugin for her research lab. Two things slow her down: restarting the whole tool to see a skill she just added to the plugin, and hook failures that send her back to rerun everything with extra diagnostics.

Claude Code 2.1.98 improved both. The `/reload-plugins` command now picks up plugin-provided skills without requiring a restart, so Sofia runs that command in her open session after adding a skill. For hooks, which Claude Code runs at set events such as prompt submission, errors in the transcript now include the first line of stderr, the standard error output. The stated purpose is self-diagnosis without `--debug`: she reads that first line in the transcript to see what went wrong. Only the first line of stderr is included.